An integration consultant has two changes in mind for a Claude plugin she relies on. One is a misspelled word in a reference page. The other is an entirely new use case that would take her a weekend to write. She wants to know whether both follow the same steps.

They don't. The contribution guide of the Zoom plugin, in the anthropics/knowledge-work-plugins repository, splits its process by size. Small changes such as typos and clarifications need three steps: fork the repository, make the change, and submit a pull request with a clear description. Larger changes, meaning new use cases or skills, begin with an issue opened first to discuss the proposal. After that the contributor forks the repository, creates a feature branch, follows the skill format guidelines, and submits a pull request. Her typo can go straight to a pull request, while the use case starts with an issue.